**Q: I assumed vault credentials only had created, archived and deleted webhooks, the same as vaults. Am I missing anything?**

You are missing one. The Claude API's beta webhooks have four event types for vault credentials, and the fourth reports a failed refresh:

- `vault_credential.created`
- `vault_credential.archived`
- `vault_credential.deleted`
- `vault_credential.refresh_failed`

Vaults themselves have three event types (`vault.created`, `vault.archived` and `vault.deleted`), so a handler copied from your vault logic would not match `vault_credential.refresh_failed`. The event type string appears in `data.type` of the `BetaWebhookEvent` payload. Note the underscore in the prefix: it is `vault_credential`, followed by a dot and the event name. For a refresh failure, the data object is named `BetaWebhookVaultCredentialRefreshFailedEventData`.